A path written in quotes looks like it should send a file to the Claude Files API, but in Ruby it sends only the quoted text. Code such as `client.files.upload(file: "slides.pdf")` leaves the real document on disk untouched, because the Anthropic Ruby SDK uploads a plain `String` as file contents. Wrapping the path in `Pathname` and `Anthropic::FilePart` fixes the call. `client.files` works without a beta header from SDK 1.64.0.

```ruby
require "pathname"

part = Anthropic::FilePart.new(Pathname("slides.pdf"), content_type: "application/pdf")
file = client.files.upload(file: part)
```